A company that requires processes to start through a corporate launcher can keep Claude Code's agent view available. In managed settings, `processWrapper` puts that launcher in front of the background-agent supervisor, the supervisor's workers, and other covered background processes. When the decision is to switch agent view off, so that `/background`, `--bg`, `claude agents`, and the on-demand supervisor are unavailable, the administrator deploys `disableAgentView`.